Replay Theater is a Claude Code mod, shared in anthropics/claude-code-playground, that records the file edits of a turn so you can step through them afterwards. It holds that replay in memory and only for the current session. Two events clear it: restarting Claude Code, and reloading the plugin. Within a session, the replay stays available until the next turn that edits files.